`client.messages.create` in the Anthropic Python SDK needs only one `tools` entry to give Claude the browser use tool, which lets it work with webpages in a browser your application runs. A minimal request sets the model, a token limit, the toolset, and a user prompt:

```python
client = anthropic.Anthropic()

response = client.messages.create(
    model="claude-opus-5-6",
    max_tokens=2048,
    tools=[{"type": "browser_toolset_20260801"}],
    messages=[
        {
            "role": "user",
            "content": "Open example.com/docs and tell me how to get started.",
        }
    ],
)
print(response)
```